A reporting assistant calls the company's own export tool, which returns a download link with an API key in the address. When Claude tries to open the link, the result is `url_not_allowed`.

Claude's web fetch tool in the Messages API refuses a URL that appears to contain a credential, such as an API key or password, unless that credential appears in the system prompt or in the text of a user message. Here the key showed up only in a tool result, which does not count. Client-side tool results are normally a valid place for a URL to come from, but the credential check is a separate rule.

To fetch the report, the application includes the full URL in a user message. The refusal arrives in an HTTP 200 response as a `web_fetch_tool_result` block with this content:

```json
{
  "type": "web_fetch_tool_result_error",
  "error_code": "url_not_allowed"
}
```